**I've written a lot in Claude Docs and built a few Claude Sheets on my personal plan. Since artifacts in chats move to my company's org, these do too, I'm guessing?**

No, these are treated differently. Claude Docs and Claude Sheets don't move when a personal Claude account migrates to a Team or Enterprise organization, even though artifacts within chats do. Export any docs or sheets you care about from the personal account before you start the move, because you can't export from that account once it closes. For a doc, you have four export formats to choose from: Word, PDF, Markdown, or Google Docs.